When a Leveraged Buyout (LBO) spreadsheet fails to update after an input changes, the listed cause is a calculated value that was hardcoded, and the correction is to always write formulas that reference source cells. A different symptom, formulas pointing at the wrong cells after being copied, calls for verifying every link and applying suitable $ anchoring. Both problems and their fixes appear among the common errors catalogued by the lbo-model skill in the model-builder plugin of anthropics/financial-services.